"Authentication: zero days, we already have keys." That line sits in the project estimate for a food bank's volunteer-coordination agent, which will work in Linear and Notion through the vendors' hosted tool servers. The keys in question power the charity's existing scripts.

The estimate needs a correction. Those are native API keys for each service's REST API, and MCP (Model Context Protocol) auth tokens belong to a different auth system. Hosted MCP servers such as `mcp.linear.app` and `mcp.notion.com` typically require OAuth bearer tokens, so a native key is typically the wrong thing to store as a Claude Managed Agents vault credential for them.

Plan time to obtain OAuth tokens for each hosted server. Save them as `mcp_oauth` credentials keyed by `mcp_server_url`, which are refreshed automatically, and attach the vault with `vault_ids` at session creation. A wrong credential does not block creation; it surfaces as a `session.error` event.